**`updated_at` in the Google-managed data controls**

`updated_at` is an RFC 3339 timestamp on `BetaGoogleManagedDataControls`, the beta Claude API object that holds a user profile's encryption key and storage bucket settings for Claude on Google Cloud's Agent Platform. It records when an update last changed a control or when a region's status last changed. Three events do not count: a region that starts or stops reading `suspended`, a change to `last_checked_at` alone, and the removal of a retired entry. An example value is `2026-08-30T09:14:03Z`.